**The `n:<text>` filter in Claude Code's agents view**

`n:<text>` is a filter that Claude Code 2.1.287 added to the agents view; it matches session names and tasks. In that release, a filter also began showing matches inside collapsed sections, and pressing Enter opened the first match. Version 2.1.288 later changed Enter for the `n:` filter so that it opens the session whose name matches best instead of the top row.